At $0.10 per million input tokens and $0.50 per million output tokens, a prompt shorter than 100K tokens is billed at the lower of two rates. Once a prompt is longer than 100K tokens, both figures are five times higher: $0.50 per million for input and $2.50 per million for output. This is Anthropic's pricing for its small model Claude Haiku 5.5 (`claude-haiku-5-5`).